`data/tls.crt` is the proxy's server certificate in the Claude Platform MCP tunnels quickstart (research preview), paired with the RSA 2048 key `data/tls.key`. Its common name is the tunnel domain held in `TUNNEL_DOMAIN`, and the developer's CA (`data/ca.crt`, `data/ca.key`) signs it for 90 days. The macOS and Linux steps end with a `chmod`:

```bash
cat > data/tls.ext <<EOF
subjectAltName = DNS:${TUNNEL_DOMAIN},DNS:*.${TUNNEL_DOMAIN}
authorityKeyIdentifier = keyid,issuer
extendedKeyUsage = serverAuth
EOF

openssl req -newkey rsa:2048 -nodes \
  -keyout data/tls.key -out /tmp/server.csr \
  -subj "/CN=${TUNNEL_DOMAIN}"
openssl x509 -req -in /tmp/server.csr \
  -CA data/ca.crt -CAkey data/ca.key -CAcreateserial \
  -out data/tls.crt -days 90 -extfile data/tls.ext

chmod 644 data/tls.key
```